A marketing assistant at a furniture shop wants to know how she can confirm that the scheduled posts really landed in the company's HubSpot account.

In Stage 5 of the canva-creator skill from Anthropic's small-business plugin, Claude first creates the campaign, passing the campaign name and the start and end dates from the posting calendar:

```
POST /marketing/v3/campaigns
```

After each social post has been staged, Claude confirms the queue with this call:

```
GET /marketing/v3/social/posts?status=SCHEDULED
```

It then shows the returned list and provides a direct link to the HubSpot campaign view, where she can see the posts herself. Social staging requires Marketing Hub Professional; on Starter or Free, the skill skips Stage 5 and exports a CSV instead.